A `PreToolUse` hook in Claude Code, which runs before a tool executes, still fires on a retried call in auto mode. The retry follows the denial "a hook changed this call's input after auto mode reviewed it", shown in interactive terminal and VS Code sessions on a direct Anthropic API connection. When Claude repeats the changed input exactly in its next response, the hook can deny the call or send it to the permission prompt. Claude Code drops any `updatedInput` the hook returns, so the input that runs is the one the server reviewed.